Position in the list serves as a message's identity when a batch of user messages goes to the Claude API for content moderation. If Claude's JSON reply reports a violation with an `id`, that value tells the application where in the batch the offending message sits. Anthropic's Python example sets this up while building the prompt, numbering the messages with `enumerate(messages)` and wrapping each message `msg` and its index `idx` in this template:

```python
f"<message id={idx}>{msg}</message>"
```